# Which "Start here" course fits? A decision guide for campus learners on Claude Academy

Claude Academy's Claude for higher education collection suggests three courses to begin with: Claude 101, AI Fluency for students, and AI Fluency for educators. The right pick depends on a person's role and on what they hope to get better at.

**Choose AI Fluency for educators if you teach, design courses, or lead in education.** It is written for faculty, instructional designers, and education leaders. The course shows them how to bring the 4D AI Fluency framework (delegation, description, discernment, diligence) into course design, learning materials, and teaching practice.

**Choose AI Fluency for students if you are studying.** Students build AI fluency skills here for three purposes: learning, career planning, and academic success. The approach is responsible collaboration with AI.

**Choose Claude 101 if the goal is using Claude in everyday work.** It starts with a first conversation and how to prompt effectively, and it continues through projects, artifacts, skills, and connected tools.

| The need | The course |
|---|---|
| Rework a course or its materials with AI in mind | AI Fluency for educators |
| Use AI responsibly for study and career planning | AI Fluency for students |
| Learn prompting, projects, artifacts, skills, and connected tools | Claude 101 |

An instructional designer who wants both a framework for teaching and working knowledge of Claude's features has two matching courses, AI Fluency for educators for the framework and Claude 101 for the features.